Timestamps, UUIDs and random IDs are the most volatile inputs that a Claude API prompt can hold, since they take a new value on every request. Prompt caching is a prefix match on exact bytes, so such a value invalidates the cache for all content rendered after it. There are two remedies. Eliminate the value from the prompt, or move it to the very end, where nothing follows it that could be invalidated.